Building a search index over past conversations for a car-repair advice tool, a developer points the indexer at everything in the workspace's bucket and wonders which data it can skip. The bucket is customer-owned storage under Enterprise Frontier Safeguards (EFS, in beta), and one category will never yield conversation text. Safety Correspondence contains no prompts and no responses. It is made up of three things: Safety Cases, which the customer's team reviews; Safety Notices; and Safety Case Responses, which come from the customer. The developer can leave it out of the index and route Safety Cases to the teammates who review them. Prompts and responses are in the other two categories: Transcripts, which are readable, and Sealed Safety Data, which is encrypted in Anthropic's format.